**Q: Without the Tool Runner, how do I get from a multi-tool response to Claude's final answer in Python? Can I drop `tools` on the second call?**

Keep `tools`: the manual pattern passes the same list again. Build one `tool_result` per call, append Claude's assistant turn, then add a single user message holding all results. Below, `client`, `tools`, `messages` and `response` come from your first `client.messages.create` request, and `run_tool` stands for your own execution function.

```python
tool_uses = [block for block in response.content if block.type == "tool_use"]

tool_results = []
for tool_use in tool_uses:
    result = run_tool(tool_use.name, tool_use.input)
    tool_results.append(
        {"type": "tool_result", "tool_use_id": tool_use.id, "content": result}
    )

messages.extend(
    [
        {"role": "assistant", "content": response.content},
        {"role": "user", "content": tool_results},
    ]
)

final_response = client.messages.create(
    model="claude-opus-5-6", max_tokens=1024, messages=messages, tools=tools
)
```

The assistant message reuses `response.content`, which contains the `tool_use` blocks that your `tool_use_id` values point to. The SDK Tool Runner automates this handling and suits most applications.